Deleting a resource or deleting lookup cache data in Celigo is covered by two tools, `delete_resource` and `delete_lookup_cache_data`. Installing a template, getting a schema and getting a skill correspond to `install_template`, `get_schema` and `get_skill`. Claude gains this set of tools through the Celigo connector, which is listed in the Claude marketplace on claude.com.